**`@ImageN` labels must appear in the prompt**

`@ImageN` labels (`@Image1`, `@Image2`, `@Image3` and onward) identify reference photos by submission order in QuickDesign jobs for nano-banana-2 and Seedance 2.0 R2V (reference-to-video). The QuickDesign skill lists forgetting them as a common mistake, because just attaching multiple images doesn't tell the model how to use them. The prompt has to name them explicitly, as in the skill's example:

```
"@Image1 holds @Image2 / @Image3 in her right hand."
```